**Q: Curious what program my agent actually wrote when it ran that big multi-agent job. Any way to see it?**

Ask the agent for it. In Claude Managed Agents (beta), that program is called a workflow, and its execution is a workflow run. Timing matters: wait until the run has ended, which its `workflow_run.status_ended` event signals, and until the session is `idle`. Then send a `user.message` that asks for the workflow verbatim and tells the agent not to launch anything new:

```text
Print the workflow that you started the run with, word for word, in one code block. Do not start another run.
```

Keep both parts of that message: the request to print the workflow word for word, and the instruction not to start another run.